The share-gadgets skill in the Gadget Flow plugin for Claude produces a short list with Gadget Flow links. The list can hold Gadget Flow products, a comparison or a blog guide, and a person can copy it and share it with someone else. The plugin's listing says the skill applies when someone asks to share, send or forward these items.